A `/v1/messages` request to Claude that declares the wait tool, or that carries a `tool_result` block with `status: "running"`, has two different data handling statuses. For zero data retention it is eligible, subject to restrictions on Covered Models. For HIPAA it is not eligible. Requests of this shape are the ones that use async tools, the Messages API feature that lets Claude keep working while a slow custom tool finishes.